Admins on Claude Team and Enterprise plans who need eligibility and setup details can find them in the admin Help Center article, Anthropic's changelog said on November 30, 2026. For organizations that are eligible, three platforms are supported: web, desktop, and mobile. Projects that already exist remain in place. These points apply to the beta of the new Projects, the feature in which Claude runs related work as parallel threads.